**`MAX_TOOL_TURNS`: a cap on tool-use turns**

`MAX_TOOL_TURNS` is the constant that the Ruby client in the Model Context Protocol (MCP) tutorial "Build an MCP client" uses to limit how many tool-use turns a query may take. A tool-use turn is one round in which Claude requests tools and the client runs them and returns the results. Capping these turns is a resource-management best practice for an MCP client that loops over tool calls, because it keeps one query from looping indefinitely.